**Q: We've enforced `forceLoginOrgUUID` for a while, so I assume every Claude Code credential my developers generate belongs to our org. Any holes in that?**

There are two commands to know about. `claude setup-token` and `/install-github-app` enforce only `forceLoginMethod`, the setting that chooses the login type. They don't enforce `forceLoginOrgUUID`, so a developer can use either one to mint a token in a different organization.

The login paths that do verify `forceLoginOrgUUID` are the terminal, the VS Code extension, and the Agent SDK, and they verify it for claude.ai account logins. Claude Console credentials are a separate gap, since Claude Code doesn't check a saved Console credential's organization at startup.